Retrying a cached Claude conversation on a different model after a refusal raises a billing question: is the cache write charged again? When the retry runs inside the SDK's fallback middleware, no second cache write is billed. The mechanism is fallback credit, which client-side fallback (beta) redeems on the developer's behalf as part of the retry.